# Code review: a Deployment for the Claude Code self-hosted Agent Proxy

A teammate submitted this excerpt for the pod that runs the self-hosted Agent Proxy, the service that Claude Code's self-hosted runners register through. Their proxy uses a request hook with a 30-second timeout.

```yaml
terminationGracePeriodSeconds: 30
containers:
  - name: agent-proxy
    env:
      - name: SELF_HOSTED_AGENT_PROXY_LISTEN_ADDR
        value: ":8443"
    livenessProbe:
      httpGet:
        path: /readyz
        port: 8081
```

**Wrong probe type.** `/readyz` is for readiness, not liveness. Change this to a `readinessProbe`. The example Deployment also sets `timeoutSeconds: 5`.

**Health address missing.** Probes and monitoring can't reach `127.0.0.1` inside the pod. Add `SELF_HOSTED_AGENT_PROXY_HEALTH_ADDR` with the value `":8081"`.

**Grace period too short.** The hook's timeout plus 15 seconds is 45, which is over 30, so `terminationGracePeriodSeconds` should be 45.

**File paths missing.** To match the example's mounts, set `SELF_HOSTED_AGENT_PROXY_KEY_FILE` to `/etc/agent-proxy-key/agent-proxy-key` and `SELF_HOSTED_AGENT_PROXY_CA_FILE` to `/etc/agent-proxy-tls/interception-ca.pem`. Set `SELF_HOSTED_AGENT_PROXY_TLS_CERT_FILE` to `/etc/agent-proxy-tls/tls.crt` and `SELF_HOSTED_AGENT_PROXY_TLS_KEY_FILE` to `/etc/agent-proxy-tls/tls.key`.

**No hardening.** Bring in the example's settings. User and group 10001 match the account that the example image creates.

```yaml
automountServiceAccountToken: false
enableServiceLinks: false
securityContext:
  runAsNonRoot: true
  runAsUser: 10001
  runAsGroup: 10001
  fsGroup: 10001
  seccompProfile:
    type: RuntimeDefault
containers:
  - name: agent-proxy
    securityContext:
      allowPrivilegeEscalation: false
      capabilities:
        drop: [ALL]
```

The first `securityContext` belongs to the pod, and the second belongs to the container.